Each call that creates a user profile enrollment link in the Claude API returns a fresh link to Anthropic's Verification Portal, and earlier links keep working afterward. Every one of them can be opened more than once until the time in its `expires_at` field. Until then, the link can be used by whoever holds it. Give each link only to the end customer whose user profile it was created for.